# Questions on sharing Claude Tag between scripts and people

A script that uses the Claude Tag API (beta, for Claude Enterprise organizations) often shares Claude Tag in Slack with other callers and with people working in claude.ai.

**My script read a Bundle's instructions, another caller changed them, and then my script wrote. Whose version remains?**
Yours. With changes to the same setting or the same Claude Tag Bundle's instructions in sequence, the last write wins. There is no precondition to attach to a request, so anything changed after your read gets replaced.

**And if both changes overlap in time?**
When the other change occurs during your request, yours can come back with a `409` conflict error.

**A nightly script resends the same values. Does each run write?**
Not when the request alters nothing: such a request writes nothing. Sending a credential's secret is the exception, and it moves that credential's `updated_at` on every request. In the SDKs the field is `updatedAt` for Java and PHP and `UpdatedAt` for C# and Go.

**Why does a stored credential ID now return `404`?**
One cause is that a person replaced the credential's secret in claude.ai, after which the ID (prefix `apc_`) returns `404`. Another is that the credential was deleted already, since a second `DELETE` on a removed resource gets `404`.